**Suppose someone learns my customer's external ID. Would that let them into the EFS transcripts or review role?**

The external ID alone isn't enough. In the Amazon S3 Terraform setup file for Claude Platform's Enterprise Frontier Safeguards (EFS), the trust policy allows `sts:AssumeRole` only to principals from Anthropic's AWS account, and all of these must hold:

- `aws:PrincipalOrgID` equals Anthropic's AWS organization ID.
- `sts:ExternalId` matches.
- `sts:SourceIdentity`, the session's purpose label, is one that the role accepts.
- `aws:PrincipalArn` fits that role's own caller pattern (`ArnLike`).
- `aws:PrincipalArn` doesn't fit the pathed-roles pattern (`ArnNotLike`).

Removal has an extra gate. The `OnlyNamedRolesMayRemove` Deny refuses any principal outside the role's named removal callers that tries to assume it with the removal source identity.